**Keeping Code Review or web auto-fix while dropping the workflow integration**

A team that still relies on Code Review or web auto-fix, but no longer wants the Claude Code GitHub Action, should leave one piece of the setup in place. That piece is listed under GitHub Apps in the repository or organization settings, and it should be uninstalled only when no other Claude feature uses it. It is the Claude GitHub App, found at github.com/apps/claude.